A business development manager has measured a month of outreach and is holding two groups of companies. Some opened deals after his team's campaign around people who changed jobs, and others were contacted and never opened one. He wonders whether either group has further use.

The roi-attribution skill in Common Room's partner-built plugin for Claude gives both as examples of lists worth saving as a segment, meaning a named group of organizations in Common Room:

- "accounts that opened opps after the Job Change play" serve as a lookalike seed for prospecting. "Opps" are CRM opportunities.
- "accounts the team sequenced that never opened one" serve as a re-engagement list.

The skill has Claude offer to save such a list when the attribution produced one worth acting on. Claude shows the manager the segment's name and count and asks before creating it.